A publishing company moved its old manuscript-editing project in claude.ai over to the newer kind of project last season. Now a developer is building a cleanup tool and sees the older editing sessions listed under the new project. She assumes that whatever appears under the project disappears with it.

The Compliance API, available to Claude Enterprise organizations, makes no such guarantee. When a project in the new projects experience was upgraded from a classic project, the API lists sessions from before the upgrade under the new project until the delete. Those pre-upgrade sessions can remain after Delete project runs. Some of them can also be deleted by the call, so their fate should not be assumed either way. Her tool should export the sessions worth keeping before it calls Delete project with a `delete:compliance_user_data` key, and it should report pre-upgrade sessions as content that can remain.